**Q: Context management strategies in Claude's beta Models API: which ones get reported?**

Three strategies have entries in the `BetaContextManagementCapability` object: `clear_thinking_20251015`, `clear_tool_uses_20250919` and `compact_20260112`. Alongside them is an overall `supported` boolean.

Each strategy entry is either a `BetaCapabilitySupport` object, which contains a single `supported` boolean saying whether the model supports that strategy, or null. Code that reads these entries therefore has to handle a null value before it looks at the inner `supported` field. This example uses illustrative values:

```json
{
  "clear_thinking_20251015": { "supported": true },
  "clear_tool_uses_20250919": { "supported": true },
  "compact_20260112": null,
  "supported": true
}
```